**Q: Which thresholds does Claude for Manufacturing ask an estimator to set?**

The machining data part of the plugin's onboarding interview asks for two. The first is the variance-flag threshold: "How far apart can two estimates of the same operation be before you want it flagged?" If you defer that one, a 15% default applies, and it is labelled as not plant-set. The second is the stale interval, given in days: "How old can a cost or an actual be before you'd stop trusting it?" Both belong to group 7, and their fields and format are defined in `config-profile.md` under *Machining data*.